**A valid JWT and still an "authentication timeout"**

An "authentication timeout" in a Zoom Meeting SDK for Windows app can appear although the JWT (the authentication token) is valid. The zoom-meeting-sdk-windows skill in Anthropic's knowledge-work-plugins repository names a missing Windows message loop as a cause of this symptom, since the SDK's callbacks are queued but never fire without one. For that reason its lookup list points the problem "Authentication times out", like the problem "Callbacks never fire", to the same Windows Message Loop guide.